**I like my deploy skill, but Claude Code sometimes fires it without my asking. Do I have to delete it?**

No, a personal or project skill can stay in place while Claude is stopped from invoking it on its own. One way is to set `disable-model-invocation: true` in the frontmatter at the top of `SKILL.md`:

```yaml
---
name: deploy
description: Deploy the application to production
disable-model-invocation: true
---
```

If you'd rather leave the file untouched, set the skill to `"user-invocable-only"` in the `skillOverrides` setting. You then run it yourself by typing `/deploy`.